A CNC workshop's desktop utility renders each part preview to a PNG file on the operator's machine. The file has no web address, and the developer wants a command that asks what the picture shows.

Claude vision accepts a local file as base64, a text encoding of the file's bytes carried inside the request. The full pattern in the Claude API TypeScript SDK reads the file, encodes it, and sends it with a question:

```typescript
import fs from "fs";

const imageData = fs.readFileSync("image.png").toString("base64");

const response = await client.messages.create({
  model: "claude-opus-5-6",
  max_tokens: 16000,
  messages: [
    {
      role: "user",
      content: [
        {
          type: "image",
          source: { type: "base64", media_type: "image/png", data: imageData },
        },
        { type: "text", text: "What's in this image?" },
      ],
    },
  ],
});
```

The bare path is relative to the working directory. Avoid `__dirname` in ES modules, where it is undefined and throws a `ReferenceError`.